**Q: Our company has people on Team and Enterprise logins for Claude Code. When settings come down from the server, does each person have to approve them, and what if the saved copy on a machine doesn't check out?**

A: Claude Code 2.1.316 changed both parts of how server-managed settings work for Team and Enterprise logins. Settings fetched from Anthropic's API now apply without an approval prompt, so nobody is asked to accept them. As for the saved copy, a stored copy of the settings that doesn't verify is refused.